**Is base64 the only way to hand Claude a PDF if I want citations? I remember always encoding files by hand.**

Base64 is one of three options. For Claude API citations, you can provide a PDF as base64-encoded data, as a URL, or by the `file_id` of a file uploaded through the Files API. Each option is a different `source` value in the Messages API `document` block, shown here in Python:

```python
{"type": "base64", "media_type": "application/pdf", "data": pdf_base64}
{"type": "url", "url": pdf_url}
{"type": "file", "file_id": file_id}
```

Here `pdf_base64` is the encoded file, `pdf_url` is the address of a hosted PDF, and `file_id` is the `id` returned by the upload. Whichever you pick, set `"citations": {"enabled": True}` on the `document` block.